A gateway or tunnel in front of an MCP server may need its own routing header even though users sign in with OAuth. The server might also want extra client metadata or a way to check where requests originate. A Claude custom connector handles these cases by sending request headers next to the OAuth bearer token on each request, and this also works with client credentials you pre-registered. Because OAuth occupies `Authorization`, that header can't be one of them on such a connection.